# Choosing a mock clock method in a Claude Code mod test

Timer-driven code in a Claude Code mod is tested against a clock that the test controls. Import `mock` from `claude-code/testing` and write `const clock = mock.clock(on)`. This clock reads `0` at first and never moves by itself. For a different starting time, give it milliseconds: `mock.clock(on, { now: 5000 })`. Then pick a method by what you need.

**You know how much time should pass.** Use `await clock.advance(1000)`. Time moves forward by that many milliseconds, every timer that comes due runs, and the call resolves afterwards, so an assertion on the following line sees the result.

**You know what time it should become.** Use `await clock.set(5000)`. The argument is a target value rather than an amount, and the clock moves forward to it just as `advance` would.

**Timers are already due and time should stay put.** Use `await clock.settle()`. A chain of zero-delay `$.clock.after` calls is the typical case.

**You want to read the time.** Use `clock.now()`. It returns the same value that the mod's own `$.clock.now()` resolves to.

**A model or process should seem slow.** Use `await clock.sleep(2000)` inside a stub, the function passed to `on` that answers in Claude Code's place. The stub holds its answer until the test has advanced that far.

The difference between an amount and a target shows up here:

```typescript
const clock = mock.clock(on, { now: 5000 })
await clock.advance(1000)
expect(clock.now()).toBe(6000)
await clock.set(8000)
expect(clock.now()).toBe(8000)
```